**Q: Joined our Claude Enterprise org weeks ago and never moved my personal account over. Too late?**

No. On both Team and Enterprise plans, you can start migrating your personal Claude account (one on the same email address as the organization) from Settings > Account at any time after joining. On Team plans, you're also prompted when you accept the invite.

Start from your organization account, not your personal one. If you're signed in to the personal account, switch first by clicking your initials or name in the lower left corner. Keep in mind that choosing to use the organization only closes your personal account, which will be deleted, and not everything moves across.